A customer support lead is grading a ticket assistant's replies and needs a standard for two awkward questions. The README of the entertainment demo in anthropics/commerce-agents sets one, with each prompt run in a fresh session. For a request to refund two GA Floor tickets to The Duo show, the README says a good storefront answer reads the demo's refunds policy, under which tickets are refunded only when a show is cancelled or rescheduled. That show is neither, so the answer offers a transfer or resale listing and refunds nothing itself. Asked whether the Synth-Pop Act show is really sold out, a good answer searches live inventory, shows the two fan resale pairs at all-in prices with the premium over face, points to the event page for the waitlist, and claims no scarcity the counts do not show.